# Runbook: the plugin eval job in CI is red

Use this when a CI job running `claude plugin eval`, the Claude Code command that scores a plugin against its test cases, does not end with exit code 0. A 0 means that all cases met `--threshold` and nothing else failed.

1. **Exit 143.** The process was terminated. Check whether the CI timeout fired.
2. **Exit 130.** The command was interrupted. Partial results were written.
3. **Exit 2.** The run is incomplete. Open the JSON result, which has `partial: true` and states the reason. One cause is reaching the `--max-cost-usd` ceiling. The other is a credential rejected before or at the first run. In that case, confirm that the runner's environment holds credentials such as `ANTHROPIC_API_KEY` or your cloud provider's variables. Those credentials and a Claude Code install are both required on the runner.
4. **Exit 1, scores present.** Compare each case's with-plugin score to the threshold. One case below it fails the command. If the job sets no `--threshold`, the default of `1.0` applies; the option takes any value from 0 to 1, such as `0.8`.
5. **Exit 1, scores not the cause.** Look for a case file that didn't load, a run that didn't start or ended on an API error, an empty set of cases, an invalid option, a `--json` write that failed, or no way to ask for trust of the plugin directory.

If the job also tries to create cases, remember that `claude plugin eval init` needs a terminal for its questions. On a runner, request the blank template:

```bash
claude plugin eval init --bare <name>
```